**Q: In Anthropic's Terraform provider I can cap how much fetched content lands in my agent's context. That cap trims big PDFs as well, doesn't it?**

It does not. The setting is `max_content_tokens`, a Number on the `web_fetch` tool in the `anthropic_beta_agent` resource, which defines a Claude Managed Agents agent. It sets the maximum number of tokens of fetched text content included in context, counted per `web_fetch` call. Binary content such as PDFs falls outside the limit. The attribute is optional and lives under `tools.agent_toolset_20260401.configs.web_fetch`.

With an example value of 5000, each call brings at most that many tokens of text into context:

```terraform
tools = [{
  agent_toolset_20260401 = {
    configs = [{ web_fetch = { max_content_tokens = 5000 } }]
  }
}]
```